**Cheat sheet for the `compaction_*` error codes, please.**

For on-demand compaction on the Claude API (beta header `compact-2026-09-04`), read them from `error.details.error_code`:

- `compaction_unavailable` (529 `overloaded_error`): a temporary server problem creating a block or reading one you sent. Retry.
- `compaction_block_misplaced` (400): summarized messages still precede the block. Delete them.
- `compaction_signature_invalid` or `compaction_content_mismatch` (400): the block's `signature` or `content` was altered. Resend it untouched.
- `compaction_nothing_to_summarize` (400): `messages` has no `user` or `assistant` content. Include at least one such message.

Not every 400 has a code. Parameter errors, like a field that can't accompany `compaction`, give only a message, so keep a fallback branch that logs it.